**Q: I feel silly talking to my laptop. If Claude can see my screen while I record a skill in Cowork, is there any point in speaking?**

There is. Narration gives Claude context that the screen alone can't supply, such as why you skip a step or how you choose between two options. The video shows which option you clicked, and your voice explains the reason.

To narrate, leave the microphone on after you click "Start recording." The microphone control lets you mute it or pick a different input. Anything you say during the session is captured, so keep passwords and secrets out of your narration. Recording a skill is available in Cowork in Claude for Mac on the Pro, Max, Ultra, and Team plans.